**Will the API reject `auto` for Claude Managed Agents if our TypeScript SDK predates it? I'd rather not upgrade mid-sprint.**

The wire API accepts `{"type": "auto"}` regardless. What an older release lacks is the typing: the TypeScript and Python SDKs type-check that value only from the release that adds it, so the complaint comes from your type checker.

In TypeScript, Python and Ruby you pass `auto`, the permission policy where the server evaluates each tool call, in the same shape as the JSON, using an object literal, dict or hash respectively:

```typescript
const toolset = {
  type: "agent_toolset_20260401",
  default_config: { permission_policy: { type: "auto" } },
  configs: [
    { name: "web_fetch", enabled: false },
    { name: "web_search", enabled: false },
  ],
};
```

Upgrading to the release that adds `auto` makes the value type-check.